**Q: What does the Zoom plugin's meeting summary example ask the model to produce, and how are tasks pulled out?**

The summary example in the Zoom plugin's AI Integration guide (partner-built folder of Anthropic's knowledge-work-plugins repository) runs after the meeting ends. Its `generateMeetingSummary` function sends the full transcript to OpenAI's `gpt-4` and asks for four things: key discussion points, decisions made, action items with owners, and follow-up needed.

Structured tasks come from a separate function, `extractActionItems`, which also calls `gpt-4` and requests a JSON array of objects with `task`, `owner` and `deadline`. The two system prompts are:

```javascript
content: `Summarize this meeting transcript. Include:
        1. Key discussion points
        2. Decisions made
        3. Action items with owners
        4. Follow-up needed`
```

```javascript
content: 'Extract action items as JSON array: [{task, owner, deadline}]'
```